`retry-after` is the response header that tells the Anthropic C# SDK how long to pause before it resends a failed Claude API request. The SDK waits as long as the header says. Otherwise, it uses a short exponential backoff, meaning a brief delay that grows from one attempt to the next. The wait falls between attempts, and by default the SDK makes up to three attempts in all for retryable errors.